Linked billing, a feature of the beta Claude Platform OAuth service, lets customers pay for a product's Claude usage through their own Claude organization. It places requirements on both sides. The developer needs an OAuth app, which registers the product with Anthropic, and an identity provider that issues tokens to the product's back end. Each customer needs a Claude organization that pays Anthropic directly.